# Pull request: stop resending the full agent when only the prompt changes

**Area:** Python admin script for Claude Managed Agents (beta)

## Problem

The script read an agent, edited its system prompt and sent every field back. While rebuilding the `tools` list, it dropped `permission_policy` from our custom tools. In Claude Managed Agents, an agent or session update that includes a custom tool without its `permission_policy` returns that tool's policy to `always_allow`, so a prompt edit also changed tool permissions.

## Change

Agent updates are partial: a field that the request leaves out keeps its stored value. The script now passes the agent ID and only what it means to change.

```python
updated_agent = client.beta.agents.update(
    agent.id,
    version=agent.version,
    system="You are a helpful coding agent. Always write tests.",
)

print(f"New version: {updated_agent.version}")
```

With `tools` absent, the stored tools stay as they are. The API generates a new agent version when the configuration changes, and the script logs it from `updated_agent.version`. Passing `version` makes the call apply only if the agent is still at the version we read. A call that drops it, like `client.beta.agents.update(agent.id, description="Writes and reviews code.")`, goes through regardless of the current version.

## Notes for reviewers

- The separate "edit tools" command still has to send `tools`. Any array sent for `tools`, `mcp_servers` or `skills` fully replaces the stored array, so the command sends the complete list and now confirms that each custom tool still carries `permission_policy`.
- An empty array or `None` for `tools` empties the field. The command asks for confirmation before sending either.
- Our Java and Go services need the same check. The field is `permissionPolicy` in Java and PHP and `PermissionPolicy` in C# and Go.
- The script skips archived agents, because the API rejects updates to them.